**Q: If Claude hosts my web app through Ample Computer, I can keep changing it afterwards and have a readable address for it, right? I don't want a one-off upload.**

That's right on both counts. With Ample Computer, a hosting plugin in the Claude marketplace, Claude can deploy and host websites, web apps and APIs, and it can update them each time you make a change. For the address, Claude can give each app a name you will remember, and the link takes the form `yourapp.ample.run`, where the first part is the app's name. So the plugin's listing describes ongoing hosting with repeated updates, together with a named web link for every app you deploy.